A marina-management vendor's developer needs lookup keys to connect Compliance API Security posture results with stored Activity Feed attestation activities (logged sign-offs). Three pairs of fields do it.

The response's `organization_id` equals the activity's `organization_uuid`; the activity's own `organization_id` has the `org_` prefix. Each `controls[].id` equals the activity's `control`, with `mdm_cowork_required_organization` counted as `mdm_chat_required_organization`. Where the response shows the attestation, `attestation.attested_at` is the same time as the `created_at` of the newest `attested`, `changed`, or `renewed` activity, compared as times, not strings.

The activity-side key in Python:

```python
def activity_key(activity):
    control = activity["control"]
    if control == "mdm_cowork_required_organization":
        control = "mdm_chat_required_organization"
    return (activity["organization_uuid"], control)
```